**`input_transformations`, message threads and user profiles in Anthropic PHP SDK 0.43.0**

The `input_transformations` field was added to beta message responses in the Anthropic PHP SDK with version 0.43.0, dated 2026-08-20. That version also brought support for message threads, which it labeled as a beta feature. A default changed in the release as well: the PHP SDK began defaulting to the `user-profiles-2026-08-18` beta.